`modal_app.py`, the script that deploys the research agent from Anthropic's claude-cookbooks repository to Modal, prints two lines for the client: a `url:` line and a `token:` line. The URL is a public tunnel URL, so the server requires the token as a bearer token on the messages endpoint, `POST /sessions/{session_id}/messages`. The only endpoint left open without the token is `/health`.